**We blocked a host in the Bundle attached to our workspace, so no channel can reach it. Block always beats allow, right?**

Not across levels. In Claude Tag, when more than one domain entry (a host allow or block rule) or credential matches a request, the order of precedence ranks Bundles attached to the channel ahead of Bundles attached to its workspace. A block entry wins only against matches at the same level.

So if your workspace's Bundle blocks `uploads.example.com` and a channel's Bundle allows it, the channel's allow entry takes priority there. To keep a host blocked everywhere, check every Bundle. The Claude Tag API, in beta for Claude Enterprise organizations only, can list each Bundle's entries.